**Q: I'm building a Windows meeting app on Zoom's SDK and want to warn people when their connection gets shaky. Does the Zoom plugin for Claude have anything on that?**

Yes. The Zoom plugin, a Claude plugin for planning, building and debugging Zoom integrations, lives at `partner-built/zoom-plugin` in Anthropic's `knowledge-work-plugins` GitHub repository. It includes a Meeting SDK for Windows example called Service Quality Monitoring, at `skills/meeting-sdk/windows/examples/service-quality.md`. The example shows how to monitor video, audio and screen sharing quality during meetings so that an app can detect network issues and notify users of unstable conditions. The approach works with both Default UI and Custom UI. It covers quality checks for the local user, a real-time callback for all users, and detailed statistics such as latency and packet loss.